A week after an administrator limited web browsing for programmers in Claude Desktop, Imani from the marketing team reports that Claude can't open pages for her in chat, even though she never touches the coding tab.

The built-in browser in Desktop's chat and Cowork (which handles longer agentic work) is the same browser as the Code tab's Browser pane. The two browsing managed settings apply to it and restrict more there than in the Code tab:

* With `browserExternalPageTools` set to `"disabled"`, Claude's tools can't open, read or act on pages in the built-in browser, including localhost pages. Users can still browse in it themselves.
* With `disableBrowserExternalNavigation` set to `true`, the built-in browser is off for users and Claude, including for localhost pages.

If Imani can still browse on her own, her symptom matches the first setting. Administrators should weigh these effects before setting either key.